**I rely on message threads to hold my conversation history. The fallback model answered and then paused, so can I count on the thread having that response when I resume?**

Don't count on it. When a request uses server-side fallback and enables Resumable Messages (beta on the Claude API, header `resumption-2026-10-08`), a message thread doesn't store a response that came from the fallback model.

If that response pauses, resume with two things: the resumption token from the paused response, and the full conversation. As with any resume under server-side fallback, keep `model` and `fallbacks` the same, and the fallback model that paused continues the turn.